**Before spending weeks on Anthropic's application, what should I ask the vendor who sent us the link?**

Ask three things, because both benefits of approval hinge on the vendor. First, does it support Enterprise Frontier Safeguards (EFS)? Your requests through its product get EFS, which is in beta, only if it does. Second, does it have Legacy zero data retention (Legacy ZDR)? Third, has it completed its own steps with Anthropic? The data retention exemption, under which Covered Models (the models that require data retention) run under the vendor's Legacy ZDR, needs a yes to both of those last two. Even with every answer favorable, approval covers only your company's internal use through that vendor, and Cyber Verification Program requests stay outside the data retention exemption.